An installation setting in the Claude Plugins API has no identifier to store. Two values locate it instead: the ID of the organization-owned Plugin and the target, which is `organization` or an RBAC Group's ID. The same pair appears in the path `/v1/organizations/plugins/{plugin_id}/installation_settings/{target}`. When a Claude Enterprise organization calls Set Plugin Installation Setting on that path, the response describes the setting for that one target as a `BetaPluginInstallationSetting` object.